Marcus is building an internal dashboard that shows who asked for a bigger Claude allowance, when the ask was granted, and what granted it. The Claude Enterprise Admin API, in public beta for Enterprise organizations with usage credits enabled, returns those details when a spend limit increase request is approved. An example approve response includes these fields:

```json
"status": "approved",
"resolved_at": "2026-05-11T10:05:02Z",
"resolved_by": {
  "type": "scoped_api_key_actor",
  "scoped_api_key_id": "apikey_01ZyXwVuTsRqPoNmLkJiHg"
},
"spend_summary": null
```

Here `resolved_at` holds a timestamp, and `resolved_by` identifies an API key by its `apikey_` ID. The requesting member appears separately under `actor` as a `user_actor` with `user_id`, `name` and `email_address`. Because `spend_summary` is null in this example, Marcus's dashboard code should accept a null value for that field.